**Why a background subagent task ends as failed with a partial result**

A background subagent in a TypeScript Agent SDK session can be aborted, reported to the parent as stalled, and marked failed with any partial result attached. Claude Code does this when no stream event has arrived within the stall limit, since each event restarts the timer. A subagent outside the background is likewise aborted and its stall reported to the parent. The mechanism is the subagent stall watchdog, and its limit is set by `CLAUDE_ASYNC_AGENT_STALL_TIMEOUT_MS`.